Noor runs a hosted coding workspace and wants her platform to limit sessions to mods that are centrally managed. She would like to apply this from her own application code, since she is the one who launches every session.

Version 0.3.328 of the Claude Agent SDK for TypeScript added support for the policy plugin's `allowManagedModsOnly` option in host-supplied `managedSettings`. The host is the application that embeds the SDK, which here is Noor's platform. On 0.3.328 or later she includes the option in the `managedSettings` that her app supplies.

Her value is not the final word. An administrator's managed settings still win, so on a machine where an admin has configured this differently, the admin's choice applies instead of the one that Noor's host sends.